Practices for improving a prompt for Claude, such as structuring it with XML tags, belong to prompt engineering, and there is a testing activity that leads up to them. That activity consists of testing prompts in an automated way. Claude Academy's course Claude with Google Cloud's Vertex AI names it prompt evaluation and presents it as the path into prompt engineering practices.